**`--drain-marker-file` for the Claude Code self-hosted runner**

`--drain-marker-file <path>` is a flag of `claude self-hosted-runner` that was added in Claude Code 2.1.271.

```
claude self-hosted-runner --drain-marker-file <path>
```

If the named file exists at a SIGTERM drain, the runner reports its exit to the server as a host drain. That report is telemetry only.